Indiana, Louisiana, Minnesota, Montana and Nebraska are the five states whose phone numbers are excluded by an AI calling plugin in the Claude marketplace. Numbers outside the United States are out of reach as well, since only US phone numbers are called. These limits apply to PlaceCall, which places outbound calls to businesses on a user's behalf.